**Do org-level arrangements like Zero Data Retention or gated beta access follow us to Claude Models on Google Cloud (Anthropic managed)?**

Neither one transfers. Setting up this platform creates a new Anthropic organization that stands apart from your company's existing ones. A Zero Data Retention arrangement held by an existing organization doesn't carry over to the new one, so don't assume it is in effect there. Restricted betas work similarly: when a beta is limited to selected organizations, the new organization needs that same access granted to it before you can use the feature. Having the beta on the organization that you use for the direct Claude API isn't enough. List any such arrangements and betas before moving workloads, and check each one against the new organization.